Developers building on Zoom keep asking three things in forums: whether Server-to-Server OAuth can be combined with webhooks, how webhook requests should be validated, and how meeting, user and report operations can be automated across a Zoom account. Those recurring questions are the starting point of a use-case guide in the Zoom plugin for Claude, a partner-built plugin found in Anthropic's knowledge-work-plugins repository on GitHub. Named "Server-to-Server OAuth With Webhooks," that guide presents the combination as a common enterprise pattern.